A team that wants each Zoom co-browsing help session to appear on a customer's HubSpot contact can create an activity noting which form was involved, how long the session lasted and whether the customer finished. In the example from the Form Completion Assistant use case of the partner-built Zoom plugin, those details go in `form_type`, `duration` and `completed`, the time is `Date.now()`, and the type is `"cobrowse_assistance"`. The method that writes the record is `hubspot.contacts.createActivity`.

```javascript
await hubspot.contacts.createActivity(contactId, {
  type: "cobrowse_assistance",
  timestamp: Date.now(),
  properties: {
    form_type: "loan_application",
    duration: sessionDuration,
    completed: formCompleted
  }
});
```